Four properties of a GitHub Actions run can limit who gets a Claude API token through Workload Identity Federation (WIF): the repository it belongs to, the deployment environment it targets, the branch it runs on, and the account that owns the repository. Repository and environment are written as a `subject_prefix`, such as `repo:your-org/your-repo:*` or `repo:your-org/your-repo:environment:production`. Branch and owner are written as `claims` entries named `ref` and `repository_owner`. All of them live in the federation rule's `match` block, which should be locked to the narrowest scope that still fits the workload.